Compound interest made sense to Omar on paper, yet he kept missing questions on his bookkeeping course's practice tests. His workaround was a spreadsheet in one window and his notes in another.

Claude can build a practice tool right in the chat, as an inline visual with the explanation beside it. The tool might be a simulation where Omar changes the inputs, a quiz that shows where he is off, or a problem that responds while he works it. He only has to ask, for example:

- "I get compound interest on paper. Give me something interactive so I can try it and see what changes."
- "Quiz me on compound interest. I want to find the gaps before the exam does."

Omar needs claude.ai on the web or a Claude desktop app, since mobile is not supported yet. All plans have the feature while it is in beta.